A desktop support specialist inherits a Windows machine that already runs standard Claude Desktop and has been asked to move it to the offline package, the build for networks that can't reach `downloads.claude.ai`. He doesn't know which version is present or whether it was provisioned.

Replacing the standard package with the offline package on Windows begins with finding out. In an elevated Windows PowerShell session, he lists the installed and provisioned packages:

```powershell
Get-AppxPackage -AllUsers -Name Claude
Get-AppxProvisionedPackage -Online | Where-Object DisplayName -eq 'Claude'
```

The output decides his next move. He looks at how many packages are installed, whether the package is provisioned, and how its `Version` compares with the offline package's version.